When deploying Claude Gateway to Cloud Run with the Terraform example from anthropics/claude-code, the gateway's URL is filled in only after the first apply. The `service_url` output gives the `run.app` URL:

```bash
terraform output service_url
```

That URL, or the user's load balancer hostname instead, becomes the value of `public_url` in `gateway.yaml`, and a re-apply follows. Until then, during the first apply, `public_url` stays at its placeholder.